A woman who runs a small online ceramics shop already uses Claude for her everyday work. She takes her payments through Stripe, and she wonders whether the two can be joined so that payment tools are available inside Claude.

The Claude marketplace has a listing that fits her question: the Stripe connector. The listing describes it as "Payment processing and financial infrastructure tools," and it can be added to Claude.

To set it up, she goes to the listing at `https://claude.com/marketplace/plugins/stripe-connector` and selects "Add to Claude," which opens in a new tab. Behind the listing is the Stripe Model Context Protocol server, which defines tools that AI agents can use to interact with the Stripe API and to search Stripe's knowledge base.